Quantium had moved to building agents natively on hyperscaler platforms (those of the large cloud providers) such as Amazon Bedrock and Google Agent Platform, deploying Claude models from a model garden, according to its executive Justin Spratt. He told Anthropic the choice was partly pragmatic. Enterprises default to whatever cloud they're already in, he said, and the hyperscalers are putting real funding behind making agent workloads easy to spin up on their infrastructure.